Two requests with the same `thinking: {"type": "adaptive"}` setting on Claude Opus 5.6 (`claude-opus-5-6`) can return differently shaped `content` arrays from the Claude Messages API. A hard planning question may produce a `thinking` block followed by a `text` block. A question that needs no thinking may produce text alone, because adaptive thinking allows the model to skip that step. A parser that assumes the answer is always first, or always second, can pick the wrong block. Selecting blocks by their `type` value avoids the problem.